In an interactive Claude Code terminal session, you may want Claude to hold on until a Model Context Protocol (MCP) task returns its result. Keep one exception in mind: if automatic backgrounding is enabled, the call is still sent to the background once the default two minutes have passed. The waiting behavior comes from the environment variable `CLAUDE_CODE_DISABLE_MCP_TASK_BACKGROUND` with the value `1`, and it needs v2.1.304 of Claude Code or a newer release.

```json
{
  "env": {
    "CLAUDE_CODE_DISABLE_MCP_TASK_BACKGROUND": "1"
  }
}
```